Instructions reach a running agent as events, the messages exchanged between an application and the agent in Claude Managed Agents (beta). The wording of the request sits in a text block, the block sits in `content`, and the whole event is placed in the `events` list sent to the session. In Python:

```python
client.beta.sessions.events.send(
    session.id,
    events=[{"type": "user.message", "content": [{"type": "text", "text": "Create fibonacci.txt with 20 numbers"}]}],
)
```

The type that marks the event as a user's message is `user.message`.